**What exactly comes out of the recent turns I keep word for word after client-side compaction on Claude Mythos 5.2? A code sketch would help.**

Their `thinking` and `redacted_thinking` blocks come out, and text and tool calls stay. The Claude API's preserved-thinking check ties thinking to the history before it, and your summary has replaced that history. Apply a deterministic rule to the stored compacted transcript: every assistant turn older than the compaction boundary is sent without thinking. In Python:

```python
def outgoing(messages, boundary):
    result = []
    for i, m in enumerate(messages):
        if i < boundary and m["role"] == "assistant" and isinstance(m["content"], list):
            kept = [b for b in m["content"]
                    if b["type"] not in ("thinking", "redacted_thinking")]
            m = {**m, "content": kept}
        result.append(m)
    return result
```

The same input then yields the same bytes on every later request and after a restart. Don't compact while a tool call awaits its result.